Help → Get Support is the menu path in the Claude Desktop app for getting help when troubleshooting hasn't fixed a problem. It applies to issues in the Code tab, where Claude Code runs inside the desktop app, after fixes such as restarting, updating, or signing in again have failed. The alternative is to go directly to the Claude support center at https://support.claude.com/.